The content-strategy skill in Anthropic's Small Business plugin tells Claude to account for inventory constraints before recommending a promotion. A product might be selling fast, but pushing it hard while inventory is low could create stockouts and frustrated customers. When stock is short, Claude should flag it, suggest that the owner confirm inventory before pushing, and raise two options: promoting a similar alternative or pausing until restock. The skill's stated aim is to drive sales, "not broken customer experiences."